An internal playground at a marketing agency has a model dropdown and a note beside each entry describing how that model reasons before answering. The developer pasted the same word, "adaptive," next to all five Claude models and considered the job done.

The label is accurate but hides a distinction. Adaptive thinking means the model decides how much to think, steered by the effort parameter. For Claude Fable 5.2, Claude Opus 5.6 and Claude Sonnet 5.6 it is always on. Claude Haiku 5.5 is listed simply as adaptive, with no always-on designation. Claude Sonnet 4.6 also lacks that designation, and its manual extended thinking mode (`budget_tokens`) is deprecated.

The notes should therefore read "always on" for the first three models only. The difference matters to anyone switching from Claude Sonnet 4.6 to Claude Sonnet 5.6, which crosses from one group into the other.